Under the Security department and the API account type, the Claude changelog lists an entry labeled Beta and dated December 17, 2026. Its subject is a new option for companies that build products on Claude, which Anthropic said could now offer eligible customers zero data retention (ZDR). The option it announces is ZDR with Enterprise Frontier Safeguards (EFS).